# Incident review: sessions stalled after the worker moved to a non-root user

**System.** This illustrative review concerns a Claude Managed Agents (beta) self-hosted environment, in which a Python `EnvironmentWorker` claims work items and runs tools in the team's container. Its sessions attach memory stores, which the worker downloads under `/mnt/memory`.

**What changed.** The team hardened the image so that the worker ran as a non-root user named `worker`. That user had no permission to create directories under `/mnt/memory`.

**What operators saw.** Soon after each claim, the session went `idle` with a `requires_action` stop reason. The team's alerts watched for session error events, and none fired.

**Why the alerts stayed quiet.** The worker fails a work item when it cannot mount a memory store at claim time, and the session emits no error event for that failure. Mount errors and background-sync errors go to the worker's log and are never reported to the session, so the event stream held no explanation.

**Root cause.** The worker log contained `cannot create the memory store's folder` together with `the worker host must make this mount path writable`. That pair of messages identifies the permissions problem.

**Fix.** The team created the directory and gave it to the worker's user:

```bash
mkdir -p /mnt/memory && chown worker /mnt/memory
```

**Recovery.** With the host repaired, operators sent `user.interrupt` to each stalled session. That event re-queued the work, and the next claim attempted the mount again, this time successfully.

**Follow-up.** Alerting now reads the worker logs. The team also treats `idle` plus `requires_action` with no error event, shortly after a claim, as the sign of a work item failed on a mount error.